If both your Model Context Protocol (MCP) server and your OAuth authorization server live on a private network, members of claude.ai can still sign in, because the sign-in flow can be routed through the same tunnel that carries Claude's requests. Setting this up matters: the Claude Enterprise MCP tunnel performs no caller authentication of its own, and the recommended practice is that every server reached through it demands OAuth.